**Claude Opus 4.6 came out in February 2026, so it should know about things up to around then, shouldn't it?**

Its knowledge ends well before the February 5, 2026 release. Claude Opus 4.6 has two cutoff dates. The reliable knowledge cutoff is May 2025, and that term means the date through which the model's knowledge is most extensive and reliable. The training data cutoff is later, August 2025.

When you are judging what Claude Opus 4.6 can be trusted to know, May 2025 is the date to go by. If your application depends on more recent knowledge, the current Opus model, Claude Opus 5.6, has a reliable knowledge cutoff of October 2026.